**Every fallback answer follows a refusal, right?**

*I treat "fallback model answered" as proof that the primary declined. One Claude API turn broke that rule: fallback model, no refusal, no `fallback` block.*

That assumption doesn't hold in the server-side fallback beta, and sticky routing is why. Sticky routing can send a turn straight to the fallback model. No model declines on that turn, so the response contains no `fallback` block.

You can still recognize the turn: look for its `fallback_message` entry when you read `usage.iterations`. An answered turn that has this entry but no `fallback` block was routed directly, so don't record it as a refusal by the requested model.